**I looked in `~/.mcp-inspector/storage` for the MCP Inspector's secrets file and found nothing. Where is it?**

Look one level up. By default the file sits beside that storage directory rather than inside it, at `~/.mcp-inspector/secrets.json`.

The MCP Inspector resolves the path of its file secret store in this order:

1. `MCP_INSPECTOR_SECRET_FILE`, if set
2. `secrets.json` inside `MCP_STORAGE_DIR`, if that variable is set
3. `~/.mcp-inspector/secrets.json`

Setting `MCP_STORAGE_DIR` therefore does place the file inside the directory you name, unless `MCP_INSPECTOR_SECRET_FILE` overrides it. This path applies only to the file store. If the Inspector is using the OS keychain or the `memory` store, your secrets are held there.